**Hooks that call a URL instead of a shell**

For a Claude Code hook to POST JSON to a URL and receive JSON in return, rather than run a shell command, the feature to use is HTTP hooks. They arrived in Claude Code 2.1.63. Two slash commands that ship bundled with the tool came in that version as well, named `/simplify` and `/batch`.